**Q: Honestly, hand-writing all that sample JSON sounds tedious. Is there a faster way to get data into the Agent SDK workshop's freeform breakout?**

Yes, borrow it from a sibling breakout. The easiest path in Anthropic's Agent SDK workshop (anthropics/agent-sdk-workshop) is to find another breakout that is close to your use case and copy its data directory into the freeform one, `02-breakouts/freeform/data`, which starts out empty by design. For the customer-support breakout, the example command is:

```bash
cp ../customer-support/data/* .
```

Copying is only the first step. Afterwards, edit the JSON so that it matches your own scenario. Customer-support is just one example, so choose whichever breakout is nearest to what you are building.